The **Memory** toggle in the **+** menu of the Claude apps controls whether a conversation draws on the user's memory and contributes to it. With **Memory** turned off, the conversation neither uses memory nor adds to it. Timing matters: the user turns it off before starting the conversation. This applies when beginning a conversation that may become a Claude Cowork task.